**Q: One of my Agent Skills emits a data format and another writes exploratory analyses. Same template wording for both?**

No. Match the strictness of an output template to what each use case needs. A template here is a sample layout placed in the Skill's instructions for Claude to follow, and the sentence that introduces it sets how binding it is.

For strict requirements, such as API responses or data formats, introduce it firmly:

```markdown
ALWAYS use this exact template structure:
```

Where adaptation is useful, as with your exploratory analyses, present it as a starting point:

```markdown
Here is a sensible default format, but use your best judgment based on the analysis:
```

Your data-format Skill gets the first line, and your analysis Skill gets the second.